# Questions Before Migrating from the OpenAI Agents SDK to the Claude Agent SDK

**Will my Python code get longer or shorter?**
It usually does both, in different places. The Claude Agent SDK has you declare tool schemas explicitly instead of leaning on type-hint introspection, so most ports add boilerplate per tool and shed it everywhere else. You also drive the agent loop yourself.

**Where do I put the agent's name?**
A top-level agent needs none. The OpenAI Agents SDK accepts `Agent(name="Expense Approver", ...)`, but the Claude equivalent, `ClaudeAgentOptions`, is a configuration value and not a named entity. Names matter for subagents, and those are set on `AgentDefinition`.

**My app uses `handoffs=[...]`. What replaces it?**
The counterpart in the Claude Agent SDK is the combination of `AgentDefinition` and the Agent tool.

**What do I need to follow the Claude Cookbook's migration notebook?**
The notebook, published March 9, 2026, runs both SDKs live, so your `.env` file needs two keys, `OPENAI_API_KEY` and `ANTHROPIC_API_KEY`. Three packages are installed:

```bash
pip install "openai-agents==0.9.3" claude-agent-sdk python-dotenv
```

**Can I use a newer `openai-agents` release?**
Version 0.9.3 is pinned on purpose, since the package has not reached 1.0 and its API changes often. If you raise the version, check again that the signatures of `Agent`, `Runner` and `@function_tool` match the code you are running.